A freelance logo designer, Kwame, scrolls through his portfolio and notices that several marks are clean and pleasant but could have come from almost any studio. Clients liked them, so he struggles to explain what bothers him.

What he is noticing has a name in the Creative Value Lens, a tool taught in Claude Academy's AI Fluency for Creative Work course. The lens identifies three kinds of value in creative work, and Distinctiveness is the one defined as what makes a work unlike any other work. It is a separate dimension from Creative Expression, the experience the work produces, and from Human Connection, the relationship the work facilitates. Kwame can pick one logo and try to state what about it exists nowhere else. If he finds little to say, he rates that logo low on Distinctiveness and considers the other two dimensions on their own terms.